**`COMPOSE_FILE` and the shell environment for restore commands**

`COMPOSE_FILE`, if you exported it for your self-hosted Claude Managed Agents stack, must also be exported in the terminal that runs restore commands on Docker Compose. That terminal must not have `ANTHROPIC_API_KEY`, `ANTHROPIC_AUTH_TOKEN`, or `ANTHROPIC_BASE_URL` set, because Compose hands them to the `cma-server` service. Check `CMA_SANDBOX_WORKSPACE_KEEP`, the workspace retention setting, as well: an exported value takes priority over `.env`, so write that value down and unset the variable in the same terminal.